`sendVideoFrame` is the `IZoomVideoSDKVideoSender` method that delivers a custom frame in the Zoom Video SDK for Windows. The Zoom plugin's Send Raw Video example (anthropics/knowledge-work-plugins) documents it as returning `ZoomVideoSDKErrors` and accepting seven parameters. Three are `char*` buffers: `frameBuffer`, which holds the Y plane or the full frame, then `uBuffer` and `vBuffer`. Four are integers: `width`, `height`, `frameLength` and `rotation`.

```cpp
ZoomVideoSDKErrors sendVideoFrame(
    char* frameBuffer,
    char* uBuffer,
    char* vBuffer,
    int width,
    int height,
    int frameLength,
    int rotation
);
```